# Review notes: a contributed pull request adding extension support to an MCP SDK

In this illustrative review, a contributor has asked the maintainers of a Model Context Protocol (MCP) SDK to merge support for an extension, an optional capability beyond the core protocol. The comments apply SEP-2133, the Final-status extensions proposal created on 2025-01-21, which records the design as accepted; the current specification governs later changes.

**PR description:** "The extension is switched on automatically, so users need no setup."

*Blocking.* SDKs MAY implement extensions, but an implemented extension MUST be disabled by default and require explicit opt-in. Please change this so that nothing is active until the user enables it.

**PR description:** "No documentation changes."

*Requested.* SDK documentation SHOULD list the extensions that the SDK supports. Add this one to that list.

**PR description:** "The SDK needs this to be fully conformant."

*Incorrect.* Extension support is not required for 100% protocol conformance, and SEP-2133 also excluded it from the SDK conformance tiers that were upcoming at the time. Maintainers have no obligation to implement any extension or to accept a contributed implementation. If we merge this, we become solely responsible for its implementation and maintenance, so we are weighing that cost.

**PR description:** "I wrote it as a plugin because I assumed the SEP demands that."

*Not required, but acceptable.* SEP-2133 does not prescribe how an SDK structures or packages extensions. A plugin system, extension points or any other mechanism is the maintainers' choice, so we will judge the layout by how it fits this SDK.